Aisha, a technical lead, ran a multi-agent research job in a Claude Code cloud session. When she comes back, the session's virtual machine has been reclaimed, and she expects the finished agents' work to be gone with it.

The job was a dynamic workflow, a script Claude writes to orchestrate many subagents. In a cloud session, Claude Code also stores the run's results with the session's conversation history, and that history outlives the VM.

Aisha reopens the same cloud session and asks Claude to relaunch the workflow. Agents that had completed still return their saved results. One exception applies: if Claude Code can't find the run's saved results at all, the relaunch fails with `nothing to resume`, and she has to ask for a new run.